**Which gems does a Ruby project need for Claude Platform on AWS, and can I keep the region out of my code?**

You need two gems, and yes, the region can live in the environment.

```bash
gem install anthropic aws-sdk-core
```

The Ruby client for Claude Platform on AWS (Anthropic-operated access to Claude through AWS) can be built in two ways:

```ruby
# values passed explicitly
client = Anthropic::AWSClient.new(aws_region: "...", workspace_id: "...")

# values read from the environment
client = Anthropic::AWSClient.new
```

The second form needs `AWS_REGION` and `ANTHROPIC_AWS_WORKSPACE_ID` set. The workspace ID routes requests to your Claude workspace, and neither value has a default. Type the class name carefully: `AWS` is all capitals in `AWSClient`, and writing `AwsClient` raises a `NameError`.